Keeping the same ID, domain, and connectors is possible for one kind of early MCP tunnel in Claude Enterprise, at the cost that long calls may be cut during the upgrade. Its values and image names differ, so no token should be created and no upgrade started until the Anthropic account team has provided the steps. This path applies to a tunnel running a `3.0.0-alpha` release of the chart.